Lucía, an analyst on a platform team, wants a chart showing how much of a memory-reorganizing job's input was stored for reuse and how much was served from that stored copy. She goes looking for separate figures for short-lived and longer-lived storage.

The job is a dream in the Claude API's Dreams API, a beta enabled by the `dreaming-2026-04-21` header, and the storage is the prompt cache. Two fields in the dream's `usage` object answer her question. `cache_creation_input_tokens` counts input tokens written to the prompt cache, and it covers both the 5-minute and 1-hour cache durations in one number. `cache_read_input_tokens` counts input tokens that were read from the prompt cache. Her chart can plot writes against reads from those two fields, taken once the dream's `status` is `completed` or `failed` and the counts have stopped changing.